Raj is about to put a code-review agent in front of paying customers. His concern is money, and he cannot say how many steps a typical request needs. His stopgap is a timer that kills the process after a while, which tells him little about what a run has spent.

The Claude Agent SDK has an option for this in its Python and TypeScript versions: `max_budget_usd` / `maxBudgetUsd`. It caps the agent loop's turns (passes through the loop) based on a spend threshold, whereas `max_turns` / `maxTurns` caps them by count. Setting a budget is a good default for production agents, because a loop without limits runs until Claude finishes on its own. Raj sets the threshold on his agent and reads the `ResultMessage`, which reports the cost and whose `subtype` and `is_error` fields show whether the run hit a limit.